A support bot for an appliance maker begins every Claude API request with the same long set of product manuals. The developer arranged for that repeated opening to be reused between requests, and then assumed it no longer took up space. Long chats still hit the size limit at the same point as before.

This is expected behavior. Prompt caching changes what you pay for the tokens in a cached prompt prefix; it does not change whether they count. The manuals still occupy the context window, the text Claude can reference while generating, including its own response. When budgeting space, the developer should count the cached manuals alongside the history and new output. If the chats regularly approach the limit, server-side compaction summarizes earlier conversation on the server; it is in beta for Claude 4.6 and later models and Claude Mythos Preview.